Claude Platform on AWS includes three APIs: the Messages API, the Files API, and the Message Batches API. Beyond those, it covers Claude Managed Agents, Agent Skills, tool use, and code execution. Anthropic gave this list in the changelog entry announcing that AWS customers could use the full Claude Platform through AWS.